Work done in a claude.ai project before it's tagged doesn't shift to the cost code that someone sets later. If a project receives `cost_code` = `CC-4410` midway through November, the usage from earlier in the month isn't counted toward `CC-4410`. For that reason, a Claude Enterprise organization that charges costs back should set the project tag ahead of the work. This timing rule governs the Usage and Cost Analytics API's reports by project tag, a beta feature that requires access to project tags.